A scheduling supervisor at an outpatient center keeps copying emails and calendar entries into Cowork by hand, and asks for Claude to read them from Google directly.

Connectors link Claude to those tools, with a firm limit. The center's Claude Enterprise organization has the HIPAA configuration applied, which brings local Claude Code and Cowork under its Business Associate Agreement (BAA) with Anthropic. Connectors, including Google Drive, Gmail, Google Calendar, and custom connectors, are off until an Owner turns each one on in Organization settings > Connectors. The built-in GitHub integration is also off until an Owner turns it on there.

The BAA doesn't cover any of them, even after they are turned on. Protected health information (PHI) must be kept out, so the supervisor can't use a connector for messages or appointments that contain it.